**Activate External Storage (Claude API, beta)**

Activate External Storage is a beta method of the Claude API that works on an organization's External Storage, meaning a storage bucket in the organization's own cloud account that Anthropic writes inference data to. The method verifies storage that is still pending and makes it available. It is an HTTP POST whose path carries the ID of the storage to activate:

```
POST /v1/organizations/external_storage/{external_storage_id}/activate
```

Verification applies to pending storage. Storage that is already available, active or draining is returned unchanged, and no check runs on it.